Not a pilot but "the default operating mode of the company": that is how one executive described AI at a data and AI firm that uses Claude on two tracks, Claude Enterprise for more than 3,000 employees and a network of production agents built on the Claude Agent SDK. The firm is JAKALA of Milan. The executive who said AI there "is not a pilot anymore" is Marco Di Dio Roccazzella, Global Managing Director of its Data and AI Business Line, quoted in an Anthropic case study.